`issuer_id`, `target` and `match` define what a federation rule does in Claude Platform's Workload Identity Federation (WIF). The rule, whose own ID has the form `fdrl_...`, uses `issuer_id` to name the registered identity provider and `target` to name a service account, the non-human identity that tokens act as. The `match` conditions act as the test. A JWT from that issuer which satisfies them can mint a token that acts as the target.